Research & development, sales & marketing, and general & administrative are the three lines that make up operating expenses. Interest income, interest expense and a line called "Other, net" make up other income (expense), and interest expense is written in parentheses, as in `($XX,XXX)`. This breakdown comes from the income statement template that the `financial-statements` skill gives Claude. The skill is in the finance plugin of Anthropic's `knowledge-work-plugins` repository.